**How do I hook an MCP server up to Claude?**

*I have a server I want to use, but I don't know what the JSON should look like.*

Add the Model Context Protocol (MCP) server to your configuration as a named entry under the `mcpServers` key. The entry has a `command`, such as `"npx"`, and an `args` array. Where the server needs environment variables, it also has an `env` object.

```json
{
  "mcpServers": {
    "memory": {
      "command": "npx",
      "args": ["-y", "@modelcontextprotocol/server-memory@2.2.2"],
      "env": {
        "MEMORY_FILE_PATH": "/path/to/memory.jsonl"
      }
    }
  }
}
```

In this example the entry is named `memory` and runs the Memory reference server at an exact version. Further servers go in as additional named entries under the same `mcpServers` key, and an entry that needs no environment variables leaves out `env`.